Technical depth in the Brand Voice plugin's tone model describes how much domain expertise or technical detail content includes, on three levels. High brings technical terminology, architecture details and specs, for technical audiences, implementation proposals and API docs. Medium explains industry terms when needed, for mixed audiences, product demos and mid-funnel content. Low is outcome-focused, puts benefits over features and uses no jargon, for executive audiences, cold outreach and social media.